**To keep things tidy, I was going to link our old org from the new EFS org in the Verification Portal. We have a BAA and Legacy ZDR. Any reason not to?**

Don't link it. With a Business Associate Agreement (BAA) and Legacy Zero Data Retention (ZDR), your current organization might already hold protected health information (PHI). Linking an organization in the Verification Portal usually includes confirming that it doesn't process PHI, and Anthropic keeps that confirmation as a no-PHI record for Enterprise Frontier Safeguards (EFS, in beta on Claude Platform). That record has to stay off your current organization.

Avoid three actions: answering **No** to its PHI question, linking it from another organization, and requesting the record. Only Anthropic support can remove the record once it exists.